**Q: Am I right that in Claude for Manufacturing's data-consolidate skill, every record dated outside the shared date range gets labeled a date-window mismatch?**

Not every record. The skill detects a date-window mismatch (Class 7 of its eight join-failure classes) by comparing each source's coverage window before joining. The rule then applies to activity records: any activity record whose date falls outside the intersection of the windows is Class 7 and no other class. Open commitments and reference history are handled differently. They are not windowed the same way, and falling outside the window never makes them Class 7. The skill keeps those rules in `join-keys.md`, under the heading "Date windows by entity".